A pet store owner reviews reorder suggestions between customers and sometimes knows better than the data, so she needs to see quickly which assumption to change. The inventory-planner skill in Anthropic's small-business plugin tells Claude to say which sales rate went into each number.

There are two such rates. `stockout_velocity`, the higher of the 7-day and 28-day daily rates, drives the stockout date, and `sizing_velocity`, the 28-day rate, drives the reorder quantity. The skill's example wording is "running out on the 5.8 rate, ordered on the 4.1 rate", and an owner who sees that can override either one in seconds.

Claude is also told never to use one term such as "planning velocity" for both rates. The skill's reason is that the two numbers differ on exactly the items that matter most.